# Questions and answers: Claude for Outlook failures on Bedrock and Vertex AI

**Which connections do these answers cover?**
Four of them: Bedrock direct (the add-in calls Amazon Bedrock), Vertex AI direct (it calls Google Cloud Vertex AI), and LLM gateways configured with `gateway_api_format: bedrock` or `gateway_api_format: vertex`.

**Why does Outlook show a model menu when messages are failing?**
On these connections the Claude add-in fills the menu from a built-in model list. An entry in the menu doesn't establish that your account or project has that model enabled.

**What should a user do when the selected model fails?**
Open the model menu at the bottom of the chat pane and choose a different model.

**What if every model in the menu fails?**
The IT team confirms that at least one of the menu's models is enabled in the account or project that serves the requests. On a gateway, the team also confirms that the gateway routes that model's ID. The user then selects that model in the menu.

**Our gateway uses `gateway_api_format: anthropic`. Do the same steps apply?**
No. That format takes its models from the gateway's own list, and the fix has four parts. The IT team serves a supported model under an ID that Outlook accepts, for example Claude Opus 4.7 as `claude-opus-4-7` or Claude Opus 5 as `claude-opus-5`. It lists that ID in the `GET /v1/models` response, allows users' tokens to call the model, and asks users to reopen the Claude pane.

**Which models does Outlook support?**
A Claude Opus model at version 4.7 or later, or a Claude Sonnet model at version 5 or later.